Troubleshooting a low runner count in a fixed Claude Code self-hosted fleet follows two steps in order. Begin with the runner workloads, which run the cloud sessions on your hosts. Move on to the Prometheus scrape targets when every workload turns out to be running, since the count includes only runners that are registered and scraped. This is the response to a firing `ClaudeRunnersBelowFloor` alert. Self-hosted environments are a public beta feature of Team and Enterprise plans.